`python hosting/modal/modal_app.py` deploys the Python Claude Agent SDK research agent to Modal in the Claude Cookbook recipe "Hosting your agent" and prints three values: the sandbox ID, the URL and the bearer token. With the URL stored in `MODAL_URL` and the token in `MODAL_TOKEN`, a POST request sends a prompt to session `demo-1`. The response streams `event: message` events that carry SDK messages and closes with `event: done`.

```bash
python hosting/modal/modal_app.py

curl -N -s -X POST "$MODAL_URL/sessions/demo-1/messages" \
  -H "Authorization: Bearer $MODAL_TOKEN" \
  -H 'Content-Type: application/json' \
  -d '{"prompt":"..."}'
```